The designer of a fantasy football app mocked up a progress indicator with one tick per lookup, assuming that each lookup is a separate call from the app. A question like "compare these three running backs over recent games" would show several ticks filling in.

That assumption doesn't match server-executed tools on the Claude API, which Anthropic runs on its own infrastructure. With `web_search` and `code_execution` enabled, a single request might trigger several web searches or code executions before any response comes back. Claude could look up each player and run the comparison within that one request.

The app's request count therefore says little about how many operations ran. The developer can treat the request as one wait and afterwards list the steps from the response's `server_tool_use` blocks, which show what ran and what came back. A `stop_reason` of `"pause_turn"` means the work isn't complete yet.